**What jobs are Claude Tag Bundle credentials meant for?**

There are four. A Bundle credential is a stored secret that lets Claude work with an outside service from Slack, and you manage it with the Claude Tag API (beta, Claude Enterprise organizations only). Reach for one when:

- Claude should call a service that authenticates with an API key, a password or a private key.
- A pipeline or a secrets manager rotates your secrets and has to deliver the new values.
- You must audit which credentials a given Bundle holds.
- Claude has to stop using a particular credential.

The first case is about giving Claude access. The other three are about maintaining, reviewing and ending that access.